A design lead has seen a memo naming several patents near his team's new lock mechanism and wants to post the patent numbers in the general engineering chat so everyone can look.

The fto-triage skill in Anthropic's ip-legal plugin (claude-for-legal repository), which produced the memo as a first look at potentially blocking patents, says not to: "Do not discuss specific patents surfaced by this triage outside privileged channels."

The skill explains that reading its triage is reading something about patents, and that this can, in some circumstances, factor into a willfulness analysis down the road. Willful infringement, it notes, can follow from knowing about a patent and proceeding anyway. This risk is one reason the output is marked as privileged when a lawyer is using the skill, and is framed as research to take to counsel when the user is a non-lawyer.